**Choosing the next course**

A high school science teacher has just finished learning how AI behaves and where it tends to fail. He understands the machine better now, yet he wants more depth on his own part of the work, and he is unsure what to study next.

Claude Academy divides this ground between two courses. AI Capabilities and Limitations, the one he completed, supplies the machine-side context. AI Fluency Framework & Foundations goes deep on the human competencies of using AI. For anyone who has finished AI Capabilities and Limitations and has not yet taken AI Fluency Framework & Foundations, Claude Academy names the latter as the natural next step. The teacher should enroll in that one, carrying over what he learned about the machine as background for the human skills it develops.